A Claude Code adoption dashboard in Google Cloud Monitoring, built from Claude Code's OpenTelemetry metrics, typically shows active developers, the number of sessions over the last 24 hours and total tokens consumed. It can also display blocked requests, which occur when developers hit spend caps enforced by the Claude apps gateway, the self-hosted service that sits between Claude Code and Claude on Google Cloud. Anthropic suggests connecting that blocked-requests metric to an existing ticketing system, giving developers a workflow for requesting an increase.